The 4Ds, as Claude Academy's AI Fluency for Students course applies them to learning, are Delegation, Description, Discernment and Diligence. The lesson "AI as a learning partner" walks through each one in a study context. Delegation covers knowing the learning goal and choosing a suitable AI system, Description covers steering the AI toward tutoring, Discernment covers judging whether learning is taking place, and Diligence covers academic policies and ownership of submitted work.